A social studies teacher plan should name only what each student worksheet actually prints, as in "Source A read (annotation guide), Sourcing organizer, Claim paragraph". So Claude is instructed to go through the finished worksheet for a tier from top to bottom and list, in 40 words or fewer, each task and its scaffold, any tier-only add-on, the exit ticket, the "If you finish early" anchor task and the Reflect prompt. Restated text, "on request" supports, dropped organizers and cells copied between tiers are barred. This is the Worksheet tasks row, filled in last, in Anthropic's `k12-lesson-differentiation` skill.